**Q: My MCP tool needs users to scroll and search through a long list and see previews. Elicitation should handle that, right?**

It's the wrong fit, according to the `build-mcp-server` skill in Anthropic's mcp-server-dev plugin. Elicitation lets a server send a flat JSON schema that the host renders as a native form, which works for confirming, picking an option or filling a short form. When those flat-form constraints don't fit, the skill tells Claude to recommend an MCP app, a server with interactive widgets shown in chat. The triggers it names are custom layout, large searchable lists, visual content and live updates. A searchable list with previews meets two of them, so the skill directs Claude to hand the work off to the `build-mcp-app` skill.